A finance analyst asks the observability engineer which developers use the most tokens in Claude Code and on which models. The engineer has been answering with a monthly survey and a spreadsheet, and he would prefer real numbers in the monitoring tools the company already runs.

If the company's developers sign in through Claude apps gateway, the self-hosted service between Claude Code and the model provider, that data is available. The gateway relays usage telemetry to the organization's own observability stack. Each configured destination receives OpenTelemetry Protocol (OTLP) metrics by default, carrying token counts, model, and user identity.

Logs and traces work differently: they are opt-ins, chosen per destination. The engineer configures his OTLP collector as a destination and gets what the analyst asked for from the default metrics. A second destination used for troubleshooting could opt in to logs and traces separately.